**Q: Our engineers already run their own simulations. What problem is trade-study-report in Claude for Manufacturing supposed to solve for them?**

It targets the paperwork that follows the simulations. The skill states its premise this way: "The analysis is the expert work; the memo is assembly." By its account, an engineer runs the simulations and then loses a day or more turning the results into a document. That time goes to assembling scores, writing up the reasoning, formatting a table, and defending the result the first time someone asks "what if cost mattered more?" The trade-study-report skill does this assembly, producing a scored comparison of the design options and a decision memo, while the simulations stay with the engineer.